**Two active tabs, or none, in a tab report**

An executor for the browser use tool lists three open tabs and flags two of them `active: true`. The Claude API responds with `invalid_request_error`, and it would do the same had none been flagged, because a non-empty list requires exactly one. Reusing a `tab_id` or exceeding a field's limit is rejected likewise. So is attaching the report to a failed call's `is_error: true` result, attaching it to a result for something other than a browser member call, or sending two reports in one result. The block governed by these checks is `browser_state`.